**Adding tools to a text-only Claude API project**

A Python project that starts offering tools to Claude receives more complex content than before. When Claude decides to call a function, the assistant message holds several blocks, typically a text block and a tool use block, and all of them must stay in the conversation history that the developer manages. Any code that accepts only a single text block has to be changed to accommodate these structures. The places to check are message-building helper functions such as `add_user_message()` and `add_assistant_message()`, which need to handle multi-block content.